`pending` is the `status` of a Compliance API remote session that is still being provisioned. No transcript exists for it yet, so `GET /v1/compliance/apps/sessions/remote/{session_id}/messages` answers 404 until provisioning has completed. The other four values are `active`, `paused`, `archived` and `failed`. There is no value for deletion, because a deleted session is never returned at all. These endpoints are open only to Claude Enterprise organizations.